Data preparation in the Claude Cookbook guide "Summarization with Claude" (August 7, 2024) is the step that comes before any document is summarized. It consists of extracting the text from a PDF, cleaning that text, and making sure it is ready for input to the model. The step is skippable for anyone who already has the text from copy and paste: in that case the Python variable is defined directly as `text = <text blob>`, with the pasted text in place of the placeholder.